# Design note: rolling out a Claude Code launcher across a fleet

**Goal.** The processes Claude Code starts from its own binary must go through the company's mandatory launcher script at `/opt/corp/launcher`, and the launcher must know which profile to apply.

**Mechanism.** We use `CLAUDE_CODE_PROCESS_WRAPPER`, the variable that routes Claude Code's own processes through a launcher. We considered `CLAUDE_CODE_SHELL_PREFIX`, but it serves a different need: wrapping the shell commands Claude runs for the user, such as Bash tool calls, hooks and stdio MCP server start commands. Wrapping the `claude` command on `PATH` is also not enough, because the background service and the sessions it hosts start from the binary's direct path.

**Value.** The launcher's own arguments go after its path, giving `/opt/corp/launcher --profile cc`. The `processWrapper` setting takes the same format. The script removes `--profile` and `cc` before its `exec` call. Claude Code parses the value as an argument list rather than a shell command, so variable expansion and globbing aren't available.

**Delivery.** Administrators push the variable in the `env` block through managed settings, which distributes it to the fleet. On machines we can't restart, the first session started after the push retires a leftover unwrapped on-demand background service. A machine where no new session starts keeps that service until one does.

**Known gaps.**

- Windows ignores the variable. Processes there start unwrapped and keep working, with only a warning in the debug log, so the rollout plan counts Windows machines as unwrapped.
- Versions before v2.1.208 ignore the variable. Versions before v2.1.210 ignore the `processWrapper` setting without reporting an error.